A successful update to a CMEK external key config in the Claude API comes back with HTTP 200 and the config itself. An example response has an `id` of `ekey_01SDCCSbTxrXDpWc1phhtcfK`, a `type` of `"external_key"`, and an `attachment` of `{"type": "attached"}`. It also carries `display_name`, `geo`, `provider_config`, the timestamps `created_at` and `updated_at`, and `user_profile_id`. The beta Update External Key endpoint names this return type `BetaExternalKey`.